**`CLAUDE_CODE_MAX_WEB_SEARCHES_PER_SESSION` and the WebSearch limit**

`CLAUDE_CODE_MAX_WEB_SEARCHES_PER_SESSION` sets a limit on WebSearch calls in Claude Code that differs from the default. That default changed in version 2.1.359, released January 5, 2027, when it rose from 200 calls to 1,000 calls. Setting the variable picks another number, such as the earlier default:

```
CLAUDE_CODE_MAX_WEB_SEARCHES_PER_SESSION=200
```